An analyst who wants to question an open workbook, revise an assumption without breaking the formulas tied to it, chase down an error, or fill in a model can do each of these tasks without leaving the spreadsheet. The Anthropic product for this need is Claude for Excel, an Excel add-in offered to Pro, Max, Team, and Enterprise subscribers that brings Claude into the place where the workbook is already open.